**ZDR status of prompt caching and its exceptions**

ZDR, short for zero data retention, covers both forms of Claude prompt caching: automatic caching with a top-level `cache_control` field and explicit breakpoints on content blocks are each ZDR eligible. Anthropic does not store the raw text of prompts or of Claude's responses. The exceptions are when a model's own data retention requirements apply, and where storage is needed to comply with law or to combat misuse.